Three AWS values (an access key ID, a secret access key and a session token) sign a cURL call to Claude in Amazon Bedrock on the `bedrock-mantle` endpoint. The first two are joined with a colon after `-u`, and the third travels in a header. The call also declares JSON content and API version `2026-10-21`.

```bash
curl https://bedrock-mantle.us-east-1.api.aws/anthropic/v1/messages \
  -u "$AWS_ACCESS_KEY_ID:$AWS_SECRET_ACCESS_KEY" \
  -H "x-amz-security-token: $AWS_SESSION_TOKEN" \
  -H "content-type: application/json" \
  -H "anthropic-version: 2026-10-21" \
  --aws-sigv4 "aws:amz:us-east-1:bedrock-mantle" \
  -d '{"model": "anthropic.claude-opus-5-5", "max_tokens": 1024, "messages": [{"role": "user", "content": "Define latency."}]}'
```

For `us-east-1`, the signing option is `--aws-sigv4 "aws:amz:us-east-1:bedrock-mantle"`.